**Decision guide: a running Managed Agents MCP server that misbehaves**

Use this guide once the TypeScript MCP server for Claude Managed Agents (the `managed-agents/mcp-server-typescript` quickstart in anthropics/claude-quickstarts) has started but calls still go wrong. Begin by finding the layer that produced the symptom.

**Did the request fail at the HTTP layer?**
- A 401, or a connector showing "couldn't connect", points to one of three things: the URL is wrong, the server can't be reached, or the tokens don't match.
- A 421 means the server does not recognize the `Host` header. Add the tunnel or deploy hostname to `ALLOWED_HOSTS`, including the port if the client sends one.
- A 403 means the request's `Origin` header is absent from `ALLOWED_ORIGINS`. The caller is a browser, not an MCP client.

**Did a tool refuse?**
The answer "not available through this server" means that the requested agent, or the agent behind the requested session, is missing from the `ALLOWED_AGENT_IDS` allowlist. Check the spelling too, because a nonexistent ID draws the same text.

**Did the call succeed with nothing to show?**
`wait_for_idle`, which blocks until the backend agent's turn ends, can come back with an empty `reply`. Look at `status` first, since any value other than `"idle"` can explain it. If the status is `"idle"`, the agent finished without emitting text, for instance after only tool calls. `list_events` gives the full log in both cases.

**Does each turn start a new session?**
The server is stateless, and the frontend Claude holds the `session_id`. This symptom means the ID isn't being carried between calls. The quickstart's remedy is tighter Project instructions.